**Q: I asked Claude Code to add a setting for me and the edit failed with `Unrecognized field: sshHostCommands`. My terminal version is recent. Is the key invalid?**

The key is valid. In Claude Code versions before v2.1.307, the Edit tool refused any change that added `sshHostCommands` to a valid settings file and returned that error. On those versions, open the file in a text editor and add the key yourself. Claude Code still loads a settings file containing it.

Your terminal's version may not be the relevant one. If you were working in Claude Desktop, what matters is the Claude Code version used by the Code tab. The setting itself adds SSH connections to Desktop whose host comes from a command's output.